Two teams at a retailer each run Claude Code's self-hosted Agent Proxy and ask how tightly they can restrict the calls that sessions make as its cloud identity. The best-effort blocks are set in `SELF_HOSTED_AGENT_PROXY_BLOCK_DANGEROUS_CLOUD_CALLS`, and the right value depends on the work.

The reporting team's sessions only do S3 reads, Google Cloud `GET` reads, and BigQuery queries. That team sets `all`, which blocks every type of call the variable knows.

The forecasting team's sessions send predictions to Google Cloud's Agent Platform, which are `POST` calls. The `read-only` type must be omitted when sessions write, call other AWS services, or send Google Cloud calls as `POST`. This team lists only the types whose calls its sessions don't need, and `secrets,credentials,compute,storage` blocks the other four.